A live, secure connection between an AI tool and a global employment system is what Remote's Claude marketplace listing says its connector provides. The claim is made for "any AI tool", and the system on the other end is Remote's employment infrastructure, which spans areas such as contracts, payroll, compliance and time off. The listing names this connector Remote MCP.